**Q: We need Zoom Team Chat to talk to Snowflake and to our Oracle ERP system. Any official reference implementations for third-party integrations?**

Zoom has a sample for each, according to the repository list in the partner-built Zoom plugin in Anthropic's knowledge-work-plugins repository. `zoom-teams-chat-snowflake-sample` shows a Snowflake and Cortex integration; note that its name is spelled "teams-chat", with an s. `zoom-erp-chatbot-sample` shows an Oracle ERP integration. A third sample in the Team Chat & Chatbots group also connects outside services: `Zoom-Chat-Neural-Search-Assistant-Sample` is a search bot built with Cerebras and Exa. All three are official Zoom repositories under github.com/zoom.